**Q: I'm using the Zoom plugin for Claude and need to work out which OAuth permissions my Team Chat app should request. Is there a list anywhere in the plugin?**

There is. The Zoom plugin, kept under `partner-built/zoom-plugin` in Anthropic's knowledge-work-plugins GitHub repository, includes a reference of Zoom classic OAuth scopes at `skills/oauth/references/classic-scopes.md`. A scope is a named permission that an app requests, and the file gives each one a short description and a list of associated APIs. It cites Zoom's own page, developers.zoom.us/docs/integrations/oauth-scopes/, as its origin.

Look under the Chat category. It includes the scope families `chat`, `chat_channel`, `chat_contact` and `chat_event`, with individual scopes such as `chat:read`, `chat_channel:write:admin`, `chat_contact:read` and `chat_event:write`.